**Viewing a pathology slide in a Claude chat**

"Find the slide the most enriched in eosinophils from cohort TCGA_BRCA and plot it" is the kind of request a researcher makes to look at the tissue behind a result. The whole-slide image comes back inside Claude's chat interface, which builds confidence in what Owkin's Pathology Explorer model reports. The integration that makes this retrieval possible is the Owkin connector for Claude.